A plant-nursery kiosk must always look up a species through its `find_plant` function, so the developer configured requests to compel that call. On Claude Sonnet 5.6 the requests are refused.

Compelling a call means setting `tool_choice` to `any` or `tool`. The Claude API returns a 400 for both values on Claude Opus 5.5 and 5.6, Claude Sonnet 5.5 and 5.6, Claude Fable 5.1 and 5.2, and Claude Mythos 5.1 and 5.2. The working pattern is:

```json
{"tool_choice": {"type": "auto"}}
```

The prompt then names the wanted tool, for instance "Use find_plant to look up the species." Adding `strict: true` gives arguments that are valid against the tool's schema. If the forced call existed only to obtain data in a fixed shape, structured outputs are the other option.